**Coding agent, Python SDK, built-in file and shell tools. End users' messages get relayed in. What policies per tool?**

Set them explicitly, because the agent toolset in Claude Managed Agents (beta) defaults to `always_allow`, which runs every call without approval. That policy suits `read`, `glob` and `grep`, which read sandbox files and change nothing. `bash`, `write` and `edit` normally get `auto`, where the server evaluates each call. Use `always_ask` on any of those three whose changes outside the sandbox you cannot undo. Since you relay end-user text, `bash` needs `always_ask`:

```python
tools = [
    {
        "type": "agent_toolset_20260401",
        "default_config": {
            "enabled": False,
            "permission_policy": {"type": "always_ask"},
        },
        "configs": [
            {"name": "read", "enabled": True,
             "permission_policy": {"type": "always_allow"}},
            {"name": "edit", "enabled": True,
             "permission_policy": {"type": "auto"}},
            {"name": "bash", "enabled": True,
             "permission_policy": {"type": "always_ask"}},
        ],
    }
]
```